**Data gathering in order: queries and files for the Equity Research Tear Sheet**

The tear-sheet skill in the S&P Global plugin (GitHub repository anthropics/financial-services) gives Claude a query plan to start from when building an Equity Research Tear Sheet, a company snapshot for investment analysts. If results come back incomplete, the skill says to break them into narrower follow-up queries. Most results are to be written immediately to intermediate files in `/tmp/tear-sheet/`.

1. **Query 1, profile and market data.** The results go to `company-profile.txt`.
2. **Query 2, historical financials.** Claude asks for revenue, gross profit, EBITDA, net income, EPS, free cash flow, total debt and cash over the last 4 fiscal years and saves the raw values to `financials.csv`. The Financial Summary displays 3 of those years; the earliest serves only to compute year-over-year (YoY) growth.
3. **Query 2b, segments, if available.** Revenue by segment is requested for the last 2 fiscal years, since YoY growth needs two. The data goes to `segments.csv`. When no segment data returns, both the file and the Revenue & Segment Breakdown are skipped, and no blank table is left behind.
4. **Query 3, valuation and consensus.** This query produces two files: multiples go to `valuation.csv` and estimates go to `consensus.csv`.
5. **Query 4, the most recent earnings call.** Takeaways and guidance go to `earnings.txt`.
6. **Query 5, stock performance.** Returns cover 1 month, 3 month, 6 month, 1 year and YTD. This query has no intermediate file, and its data goes directly into the document.
7. **Query 6, peer comps.** It runs only if the user provided comparable companies, is repeated for each one, and is saved to `peer-comps.csv`.